PostgreSQL 16 and Redis 7 are pre-installed in Claude Managed Agents (beta) cloud sandboxes. PostgreSQL includes the server and the `psql` client, and Redis includes the server and `redis-cli`. Neither server is running by default. SQLite is also available, reached through language bindings such as the `sqlite3` module in Python.